After closing time, an auto repair shop's chat assistant should stop ordering parts. The developer's first idea is to delete the ordering tool from the request at 6 p.m., even in chats already underway. The assistant runs on Claude Haiku 5.5 through the Messages API and sends earlier thinking blocks, which carry the model's reasoning, back with each request.

Deleting the tool breaks a rule of this model. A Claude Haiku 5.5 thinking block remains valid only while everything sent ahead of it is unchanged: the `system` prompt, the `tools`, and every earlier message. Conversations should therefore be append-only.

The developer leaves `system`, `tools`, and past messages alone, and puts the new information in the next user turn:

```json
{ "role": "user", "content": "Parts ordering is closed until morning. Can you quote new brake pads?" }
```